**Q: What is the research-synthesis skill in Anthropic's knowledge-work plugins, and what does it do?**

It is a skill in the Design plugin, which lives in Anthropic's GitHub repository anthropics/knowledge-work-plugins. The file that defines it is `design/skills/research-synthesis/SKILL.md`. Its stated purpose is to "Synthesize user research into themes, insights, and recommendations." You use it when you have raw material, such as interview transcripts, survey results or support tickets, that needs to be distilled into patterns, user segments and prioritized next steps. The Design plugin was designed primarily for Cowork, Anthropic's agentic desktop application, and it also works in Claude Code.